**Hi, new to all this. Can the HR plugin's policy lookup tell me how many vacation days I personally have left, or does it just explain the general rules?**

It depends on what is connected. The policy-lookup skill in Anthropic's human-resources plugin can draw on an HRIS, the HR system that holds employee-specific details, and it writes that connector as the placeholder `~~HRIS`. If the HRIS is connected, the skill tells Claude to pull details about the individual employee, such as PTO (paid time off) balance, benefits elections and enrollment status. So your own balance relies on that connection. The standalone mode covers plain-language policy questions and searches of a handbook you paste in.